**Planning to let other teams submit agent definitions as YAML, which my job feeds to `ant` on stdin. Sensible design?**

The mechanism fits, but check whom you trust. A JSON or YAML document on stdin is how the `ant` CLI takes nested or multiline request bodies for the Claude API, and it sends every field in the document, including nested ones with no matching flag.

The risk is file references. If a document contains a value such as `@./notes.txt`, the CLI reads that file and sends its contents in the request, and the document can name any file that you can read. Accept a stdin document only when you trust whoever wrote it as much as you trust your own command line.